**Recomputing a Zoom webhook signature**

To check an incoming Zoom webhook, a bot recomputes the signature and compares it with the one it received. The RTMS (Real-Time Media Streams) bot example in the partner-built Zoom plugin for Claude signs a message of the form `v0:${timestamp}:${JSON.stringify(body)}` with HMAC-SHA256, using the webhook secret token as the key. The hex digest gets `v0=` in front, and both strings are turned into buffers for `crypto.timingSafeEqual`. These steps form the function `verifyWebhookSignature`.

```javascript
const message = `v0:${timestamp}:${JSON.stringify(body)}`;
const hmac = crypto.createHmac('sha256', WEBHOOK_SECRET_TOKEN);
const computed = 'v0=' + hmac.update(message).digest('hex');
```